Claude for Excel, the add-in that brings Claude into Microsoft Excel, is generally available on four Claude plans: Pro, Max, Team, and Enterprise. People on any of these plans can use it to ask about open workbooks, adjust assumptions, debug errors, and build or populate models. A supported Excel version is needed as well, which means Excel on the web or a qualifying build of Excel on Windows or Mac.